**Troubleshooting `ant` commands that skip Google Cloud**

Suppose a shell has `GOOGLE_CLOUD_PROJECT` exported and a command passes `--google-cloud-base-url`, yet the `ant` CLI still isn't using Claude Models on Google Cloud (Anthropic managed). That is expected, because neither setting selects this offering, alone or combined. The CLI switches over when it is given a project, workspace ID or location. Add at least one of these flags:

```bash
--google-cloud-project my-project-id
--google-cloud-workspace-id wrkspc_01AbCdEf23GhIj
--google-cloud-location global
```